Handling Claude Fable 5.2 refusals on the server side changes a Ruby request in three spots. The call moves to the beta messages method, a list naming the fallback model `claude-opus-4-8` is passed as `fallbacks:`, and the beta is switched on. On providers that support the feature server-side, the Anthropic Ruby SDK header value to send is `server-side-fallback-2026-07-01`.

```ruby
client.beta.messages.create(
  model: :"claude-fable-5-2",
  max_tokens: 16000,
  betas: ["server-side-fallback-2026-07-01"],
  fallbacks: [{model: "claude-opus-4-8"}],
  messages: [{ role: "user", content: "What is the capital of France?" }]
)
```